**Several tool calls already arrived; can a follow-up undo that?**

It cannot. Once a Claude API response has come back with multiple `tool_use` blocks, an option added to the next request leaves those earlier calls untouched. Preventing them requires acting on the request whose response contains the tool calls. Late placement is the likely explanation whenever `disable_parallel_tool_use`, the setting for switching parallel calls off, looks as though it had no effect.